The example merge-queue triage reference in Anthropic's anthropics/oncall-kit repository, a fictional worked example at `skills/triage/references/merge-queue.md`, opens with four symptoms. The first is pull requests (PRs) stuck in the queue while queue depth grows. The second is a queue that moves but slowly, with wait time elevated and throughput roughly normal. The third is an empty queue while merges still don't land on the target branch. The fourth is a single PR cycling, repeatedly evicted and then re-queued.